**Why one shell-modified file was restored in Claude Code and another wasn't**

Two files can both be modified by shell commands in a Claude Code conversation and end up differently after a rollback. The deciding question is whether Claude had earlier edited the file using its file editing tools in that conversation. If it had, the later shell-made modifications are reversed too. If shell commands were the only thing that ever touched the file, as with a package install, it keeps its modifications. This rule governs the "Restore code and conversation" option of `/rewind`.